# Reviewer's Checklist for a Finished Data Pack

This checklist applies to Excel workbooks that Claude builds with the datapack-builder skill, found in the Investment Banking plugin of Anthropic's financial-services GitHub repository. Each item restates a requirement of the skill.

**Tab 2, Historical Financials (the income statement)**
- Years appear as column headers in text format.
- The units, $ millions or $ thousands, are stated clearly at the top.
- All financial data uses accounting format, and numbers are right-aligned.
- Subtotals have a single underline above them, and net income has a double underline below it.

**Tab 3, Balance Sheet**
- Current assets list cash, accounts receivable, inventory, prepaid and other.
- Long-term assets list property, plant and equipment, intangibles, goodwill and other.
- Current liabilities list accounts payable, accrued expenses, the current portion of debt and other.
- Long-term liabilities list long-term debt, deferred taxes and other.
- Shareholders' equity lists common stock, retained earnings and other.
- The check Assets = Liabilities + Equity is verified, and working capital is calculated.

**Tab 4, Cash Flow Statement**
- Figures link to the income statement and balance sheet where possible.
- Net income is reconciled to operating cash flow.
- Outflows are labeled as uses of cash and inflows as sources.

**Tab 5, Operating Metrics**
- No operational metric has a dollar sign. The skill marks this as critical because these values are quantities, not currency.
- Whole numbers have commas, so a count reads 1,250 and not $1,250.
- Rates are percentages, as in 95.0%.
- Units such as customers, employees, stores or square feet are named.